**Q: I'm new to this. Aren't Claude skills and MCP basically two names for the same thing?**

No, they do different jobs. Model Context Protocol (MCP) connects Claude to third-party tools, while skills teach Claude how to use those tools well. Anthropic's December 2025 article on the two says that combining them lets a team build agents that follow its own workflows rather than generic processes that require constant correction.

Notion is the article's example. An MCP connection to Notion lets Claude search a workspace. Adding a meeting prep skill tells Claude which pages to pull from, how to format the prep document, and what the team's standards are for delivering meeting notes.